An admin sign-in is an `ant` CLI login that carries the `org:admin` scope, where `ant` is the Claude Platform command-line tool. Its reach is wider than that of a usual sign-in. A usual sign-in works inside one workspace, whereas the admin version can make changes across the entire Claude Console organization. Because of a role requirement, not every member can use it: a person needs the admin role in the organization to sign in with `org:admin`.